**The `usage` object of a session thread**

`usage` is the per-thread object that reports tokens, active seconds, cost and server tool requests in the example response of List Session Threads (Claude API, Managed Agents beta). Three of its fields are nested objects: `cache_creation`, `list_cost` and `server_tool_use`. The `amount` within `list_cost` is a string.

```json
{
  "active_seconds": 0,
  "cache_creation": {
    "ephemeral_1h_input_tokens": 0,
    "ephemeral_5m_input_tokens": 0
  },
  "cache_read_input_tokens": 0,
  "input_tokens": 0,
  "list_cost": {
    "amount": "2500",
    "currency": "USD"
  },
  "output_tokens": 0,
  "server_tool_use": {
    "web_fetch_requests": 0,
    "web_search_requests": 3
  }
}
```